# Design note: one default model for a multi-platform chat service

**Context.** Our chat service sends thinking blocks back to Claude and compacts long conversations while keeping the recent turns. We want the API-written summary to leave the thinking in those kept turns valid, which is what compaction with preserved thinking provides. We plan to run the same service on several platforms and would like a single default model.

**Constraint.** The feature is in beta on the Claude API, Amazon Bedrock, Claude Platform on AWS, Claude Models on Google Cloud (Google managed), Microsoft Foundry (hosted on Anthropic) and Microsoft Foundry (hosted on Azure). Support is per model, and the lists are not the same everywhere. The two shortest lists set our limit:

- Amazon Bedrock has four models: Claude Fable 5.1, Claude Opus 5.5, Claude Sonnet 5.5 and Claude Haiku 5.5.
- Microsoft Foundry (hosted on Azure) also has four: Claude Opus 5.5, Claude Sonnet 5.6, Claude Sonnet 5.5 and Claude Haiku 5.5.

**Analysis.** Claude Fable 5.1 is out because Azure-hosted Foundry lists no Fable model. Claude Sonnet 5.6 is out because Bedrock does not list it. Claude Opus 5.6 and both Claude Mythos models appear on neither list. That leaves Claude Opus 5.5, Claude Sonnet 5.5 and Claude Haiku 5.5, the only three models that support the feature on every listed platform.

**Decision.** We default to Claude Opus 5.5 and send compaction requests to that same model, which meets the condition that every compaction request runs on a model with preserved thinking. Claude Sonnet 5.5 and Claude Haiku 5.5 remain portable alternatives. On those two, the `block_binding` setting, which controls what happens when a thinking block fails the check, works only with `thinking: {"type": "adaptive"}`.